Getting Claude to work inside a Roam graph requires adding a connector, signing in to Roam, and then choosing one graph or several for Claude to use. After those steps, Claude can read, search and write in the chosen graphs. The connector to add for this is the Roam Research connector, which appears in the Claude marketplace on claude.com.